**Q: Didn't Brainlabs get Claude Cowork out to its whole agency in a single week?**

No. One week was the original target for having Claude live across the entire workforce, but the rollout took four weeks. According to Anthropic's customer case study, the media agency's Claude Cowork deployment reached about 1,000 employees over those four weeks. During the same period, employees authored roughly 400 skills, the custom add-ons that extend Claude's capabilities for particular tasks, covering work from presentation-building to client reporting. The case study reports a 91% adoption rate, and that figure is for North America specifically, whereas Brainlabs also has offices in the UK, LATAM and APAC.